**Suppose Claude audits expense budgets for a team of 20. What would the model actually have to read with and without programmatic tool calling?**

Without it, the budget check takes 20 separate model round trips, and thousands of expense line items get pulled into the context along the way. That adds up to hundreds of kilobytes for the model to reason over.

With programmatic tool calling on the Claude API, a supported model such as claude-opus-5-6 writes one script that runs in a code execution container. The script performs all 20 lookups, filters the results, and returns only the employees who exceeded their limits, leaving a few lines to read. The setup requires the code execution tool at version `code_execution_20260120` or later and a lookup tool marked `"allowed_callers": ["code_execution_20260120"]`.